Serializing a retry with a different JSON library, one that sorts keys or indents its output, is harmless when redeeming the fallback credit token (beta) from a Claude API refusal, since both requests are parsed before the API compares them. Changed values are a different matter. Apart from narrow allowances for `thinking`, `output_config.effort` and `output_config.task_budget`, the retry must repeat the refused request's `messages`, `system`, `tools`, `tool_choice`, `mcp_servers`, `container`, `context_management`, `cache_control`, `output_config` and `thinking`.